**`setModel()` and `supportedModels()` in the Agent SDK**

The Agent SDK's `setModel()` method switches a session's model. If Claude Code can't confirm that the requested model exists, the call fails with the `Model '...' not found` message, for example `Model 'claude-opus-9' not found`, and the session keeps running on its previous model. In the TypeScript SDK, `supportedModels()` lists the models that you can switch to.